An infrastructure engineer has spent an hour comparing system libraries on a Linux host because an error message hinted at them. Her TypeScript service uses the Claude Agent SDK, and the failure begins:

```
Claude Code native binary at <path> exists but failed to launch
```

The TypeScript SDK appends a suggestion about libc, the system's C library, to this message. That suggestion is only one possible cause. The message means that the Claude Code binary can't run, or that the directory set in the `cwd` option doesn't exist.

Before going further with libc, she should confirm that the `cwd` directory exists, that the configured path points at the `claude` executable itself, and that the file has execute permission. The usual cause of such launch failures is a resolved path pointing at something that can't run.